A Ruby program that wants to check what has happened in a Claude Managed Agents session does not have to stream events. It can poll instead, asking for the session's event list whenever it needs an update. Because that list may span several pages, the iteration should cross page boundaries on its own. In the Ruby SDK, the listing comes from `client.beta.sessions.events.list`, and the helper that walks every page is `auto_paging_each`:

```ruby
client.beta.sessions.events.list(session.id).auto_paging_each { |event| puts "#{event.type}: #{event.id}" }
```